**Declined versus failed: which Claude responses move to a fallback model**

A Claude request can go wrong in two ways that look similar to an application: the model declines, or the call fails with an error. Only the first leads to a fallback model. A declined response carries `stop_reason: "refusal"`, and any category of refusal counts. An error on the initial request travels back to the caller as it would ordinarily, with no retry. The component that draws this line is the client-side refusal fallback middleware, a beta feature of the Claude SDKs.